**Handling a Claude Academy status your code has never seen**

A completion dashboard built on the Admin API's Claude Academy enrollments may one day read an unfamiliar status, since Anthropic can introduce new ones. Count such an enrollment as not completed. The known unfinished cases are a member with no lesson started and no quiz taken on Claude Academy, a member who has done one of those things, and a member who withdrew from the course. In `status.type` these read `enrolled`, `in_progress` and `withdrawn`, in that order.